The ADITUS Evo MCP connector, which links AI assistants with the ADITUS Evo event platform, opens five areas of that platform to natural-language access. Its listing in the Claude marketplace names them as event operations, attendee analytics, ticketing, access control and real-time business intelligence. Natural-language access here means that users reach these areas by conversing with the assistant in ordinary words.